Three Claude models are missing from the thinking-off lists of both Microsoft Foundry (hosted on Azure) and Amazon Bedrock, the offering separate from bedrock-runtime. The same three can still answer with thinking turned off through the Messages API on Microsoft Foundry (hosted on Anthropic), Amazon Bedrock (bedrock-runtime), Claude Platform on AWS, both the Google managed and Anthropic managed forms of Claude Models on Google Cloud, and the Claude API. They are Claude Opus 4.5, Claude Opus 4.6 and Claude Sonnet 4.6.